# Worked example: "delete my account and send me my data first"

Suppose a privacy program manager gives this sentence to the `dsar-response` skill from the `privacy-legal` plugin in Anthropic's claude-for-legal repository. The skill handles Data Subject Access Requests (DSARs) and related requests, and its first task is classification.

**Which rights are invoked?** The skill lists these common categories:

- Access: a copy of the data plus information about processing
- Deletion or erasure: removal of the data, subject to exemptions
- Portability: the data in machine-readable format
- Correction or rectification: fixing inaccurate data
- Objection: stopping a particular processing, often marketing
- Restriction: pausing processing pending a dispute
- Opt-out of sale/share or automated decision-making, which are regime-specific rights

The sentence matches two of them, deletion and portability. The skill treats a combination like this as two linked requests.

**What law governs each one?** Before going further, Claude is told to research each invoked right: identify whether GDPR, UK GDPR, CCPA/CPRA, another US state privacy law or a sectoral regime applies, then cite the controlling statute or regulation with pinpoint references to the article or section, the scope of the right and any carve-outs. Effective dates must be noted, since data subject rights are amended frequently and new state laws arrive each legislative session. A rule that Claude has not confirmed is to be flagged as uncertain and escalated for attorney verification instead of being stated.

**What happens next?** Alongside classification, the skill calls for a check of escalation triggers, and a trigger that fires means routing the request before proceeding. The remaining sequence is to verify identity, walk the systems list, analyze exemptions and draft. Claude outputs the draft without sending it, a human reviews and sends it, and the DSAR is logged per house process.